**What values does `disableMobileSimulatorTools` take in Claude Code, and what happens without it?**

*Need the exact syntax. Also, does `false` force the tools on?*

Add this to `managed-settings.json` to block Claude's tools for the iOS Simulator pane in the Claude Code desktop app:

```json
{
  "disableMobileSimulatorTools": true
}
```

Nothing but the JSON Boolean `true` has an effect. Setting `false` doesn't force anything on; it behaves like leaving the key unset, which is the default. In either case, each person's own settings toggle in the desktop app decides whether Claude has its simulator tools, unless a different organization setting turns them off. The key is managed-only, and the terminal CLI doesn't read it.